**My team uses Claude Models on Google Cloud, the Anthropic managed offering. Which models will reconsider their plan after a tool returns?**

You're describing interleaved thinking, where Claude can reason about a tool result before its next call or answer. On Claude Models on Google Cloud (Anthropic managed), it is available in the Messages API and in Managed Agents for:

* Claude Fable 5.2, 5.1 and 5
* Claude Mythos 5.2, 5.1 and 5
* Claude Opus 5.6, 5.5, 5, 4.8, 4.7 and 4.6
* Claude Sonnet 5.6, 5.5, 5 and 4.6
* Claude Haiku 5.5

Beta support through the Messages API covers Claude Opus 4.5 and Claude Haiku 4.5, which need the deprecated extended thinking and the header `interleaved-thinking-2025-05-14`.